# Case study: a duplicated paragraph in Claude Tag instructions

A platform team uses the Claude Tag API, which is in beta and limited to Claude Enterprise organizations, to give `#release` standing guidance that Claude reads in every session. They copy the workspace's text into the channel's `instructions` and add one line, expecting the channel's copy to replace the workspace's.

The three levels, called Claude Tag scopes, now store:

- **Slack defaults:** "Keep answers short."
- **Workspace:** "Link the ticket you discuss."
- **Channel:** "Link the ticket you discuss. Name the release version."

Instructions accumulate instead of overriding. Every level's text is joined, broadest first, with a blank line between, so this applies:

```text
Keep answers short.

Link the ticket you discuss.

Link the ticket you discuss. Name the release version.
```

The repair is to store only the new sentence with Update Slack Channel:

```json
{"settings": {"instructions": "Name the release version."}}
```

The text may be at most 8,192 characters, counted after white space at the start and end is trimmed. To drop the channel's contribution entirely, send `null` or blank instructions; leaving the key out keeps the stored text. The result is `null` only when no level has any instructions.

Two follow-up requests reach the team. Someone wants "Keep answers short." reworded, but that line belongs to the organization's Slack defaults, which the API doesn't change. An organization owner edits those defaults in claude.ai, mostly on the **Slack** page. Someone else asks about a field labeled just **Instructions**. That one belongs to a Bundle and isn't among the six settings; the setting edited here is **Channel instructions** (`Instructions` in C# and Go).

A code channel or a channel shared across an Enterprise Grid can have one more level than the three listed.